Continuity errors are the target of a tool for television writers' rooms: it reads every script of a series and flags contradictions. The developer currently splits seasons into chunks, losing links between distant episodes, and her studio customers are spread over different cloud providers.

Claude Opus 4.8 suits both constraints. It launched on May 28, 2026 under the model ID `claude-opus-4-8`, with a 1M token context window, the amount of text the model can work with in one request. That window was on by default on the Claude API, Amazon Bedrock, Google Cloud, and Microsoft Foundry, so studios on any of the four got the same size. The model's max output was 128k tokens, which leaves room for a long continuity report. On the Claude API, the developer selects it with `model: "claude-opus-4-8"`.